**Where does breakdown-to-next-report fit in Claude for Manufacturing, and what is it measured on?**

It is Chain 4 of the plugin, and it links two member skills: `breakdown-diagnosis` followed by `daily-production-report`. Each member owns one of the chain's two metrics. MTTR belongs to `breakdown-diagnosis`, and the skill notes that the largest part of MTTR is usually working out what is wrong, not the repair itself. Downtime cost visibility belongs to `daily-production-report`, which prices downtime against the configured cost-per-hour every time it runs. The chain carries a diagnosis and its downtime into the next report's downtime log and exceptions.